`mcp_server_name_invalid` is an HTTP 400 error code in the Claude API beta reference. It means the model does not accept the name of an MCP server that the request names, whether in `mcp_servers` or in an `mcp_tool_use` block. The remedy is to rename the server everywhere the request names it, then retry. Details use the type `BetaMCPServerNameInvalidErrorDetails`:

```json
{"error_code": "mcp_server_name_invalid"}
```